Someone who needs to know whether Zoom MCP suits a project, and who wants a safe setup plan for Claude at the end, can find a skill written for that purpose in Anthropic's knowledge-work-plugins GitHub repository. It sits inside the partner-built Zoom plugin, which helps plan, build and debug Zoom integrations. The skill is called setup-zoom-mcp, and its path in the repository is `partner-built/zoom-plugin/skills/setup-zoom-mcp/SKILL.md`.